**Q: For a fair benchmark across the four newest Claude models, can I just send identical requests with default settings?**

Identical requests won't run at identical effort. On the Claude API, the effort parameter, which steers how much the model thinks, defaults to `high` for Claude Fable 5.2 alone. Claude Opus 5.6, Claude Sonnet 5.6 and Claude Haiku 5.5 all default to `medium`.

With effort left out, your benchmark would compare Fable at `high` against three models at `medium`. A model runs at a level other than its default only when the request sets effort explicitly, so specify the same level in every request if you want that variable held constant.